**Q: I'm new to Anthropic's On-Call Kit. When am I supposed to check whether the playbooks actually work?**

The kit, a reference implementation in the GitHub repository anthropics/oncall-kit that is not maintained, covers this in `eval/replay.md`. That file defines a replay evaluation, which grades the playbooks by running them against past incidents. It is used at four moments. The first is Phase 3 of setup, the gate that asks whether the playbooks mined from your incident history work. The second is daily during the shadow period, when diagnoses go to a review channel while humans respond as normal. The third is after any substantial playbook change, and the fourth is after major infrastructure changes. A slow calendar cadence, quarterly, backstops all four.